The dashboard for a property management company's tenant chat shows how many conversations the Claude assistant passed to staff last month. It shows nothing about the tenant with a disputed deposit who kept getting bot replies when a person was needed. The handoff count alone hides that case.

Escalation efficiency captures it. This metric measures Claude's ability to recognize when a query needs human intervention and to escalate appropriately. Tracking it means comparing two groups: conversations that were correctly escalated, and conversations that should have been escalated but weren't. The deposit dispute belongs in the second group, so the developer has to look at chats that never reached a human as well as those that did. The goal is an escalation accuracy of 95 percent or higher.